Where a pause lands matters as well as how many pauses there are. On Claude Sonnet 5, the 5-minute and 1-hour prompt caches cost the same with 5% of turns paused, since that draw's pauses came when the cached prefix was small. The median session in Anthropic's 20-issue triage job crossed over earlier, near 3% of turns: about 3.1% for Claude Sonnet 5.5, 3.1% to 3.2% for Claude Opus 5.5, and about 3.3% for Claude Sonnet 5. That crossover, measured in August and September 2026, is the break-even between the two durations.